**I defined zero agents in my Claude Agent SDK app, yet a subagent ran anyway. Where did it come from, and can I turn it off?**

It's likely the built-in `general-purpose` subagent. When Claude calls the Agent tool without a `subagent_type`, it gets that subagent, and this works even when you define no agents of your own. To remove the default, use this setting:

```text
CLAUDE_AGENT_SDK_DISABLE_BUILTIN_AGENTS=1
```

Be aware of the consequence: with it set, an Agent tool call that has no `subagent_type` no longer falls back to `general-purpose`. The call fails with `subagent_type is required`.